**Telling payment-related refusals apart**

A site reliability engineer's Go gateway files every refused Claude request under one generic alert. When a refusal is about money, the accounts team should hear of it, and today someone reads the logs to find out.

Version 2.11.0 of the Anthropic Go SDK (2026-11-17) added error codes that make this routing possible: `contract_spend_limit_reached` on messages, `user_profile_billing_not_authorized`, and error codes for linked billing refusals. She can match on them using `ErrorCode` on `Error`, which arrived in 2.6.0 (2026-11-04), and send those cases to the accounts team.

Two more additions came in 2.11.0. It added support for the `billing_policy` request parameter, in beta only. It also added webhook events for external key failure and recovery, so an organization that uses External Keys can be notified when one fails and when it recovers.